**Long waits before the first word in a contract-review tool**

Priya builds an internal tool where paralegals open a very long agreement and ask questions about it. After they press Enter, they stare at a blank panel for many seconds before any text appears. The delay she wants to shrink is time-to-first-token (TTFT), the gap between sending a request and receiving the first piece of the answer.

Speculative prompt caching, a pattern for the Claude API described in the Claude Cookbook on May 15, 2025, targets this delay. It warms up the prompt cache while the user is still formulating the query. Priya's app sends the agreement, marked with `"cache_control": {"type": "ephemeral"}`, in a one-token request as soon as a paralegal begins typing. The real question then arrives at a cache that already holds the document.